Ninety days is the look-ahead window when a user of Anthropic's claude-for-legal IP Counsel Plugin (`ip-legal`) asks what is due. Registrations facing renewal, affidavit or maintenance deadlines within that period are returned in groups ordered by urgency. The command that produces this view is `/ip-legal:portfolio`, and behind it is the portfolio skill, which also holds the registration register and the status dashboard.